**Q: One-liner to make `ant` ignore the old key and token in my environment, without touching the rest of my terminal session?**

Prefix the command with `env -u` for both variables:

```sh
env -u ANTHROPIC_API_KEY -u ANTHROPIC_AUTH_TOKEN ant models list
```

Swap `models list` for any other `ant` subcommand. The Claude API's `ant` CLI ranks an exported `ANTHROPIC_API_KEY` or `ANTHROPIC_AUTH_TOKEN` above the profiles saved by `ant auth login` (from `ant` 2.17.0, all but a profile passed with `--profile`). `env -u` removes the variables for that one command, so they no longer outrank the login profile. Strip both, because either one overrides it. Assigning an empty value is no substitute: `ANTHROPIC_API_KEY=""` still wins its slot and authenticates with an empty key.